**Q: Is Claude Science still its own separate app, or did something change?**

It changed. On December 15, 2026, Anthropic announced that Claude Science was moving out of its standalone app and into Claude on web and desktop. The core features come along with it, including searching scientific databases, running long analyses on a researcher's own computing clusters, and producing reproducible figures. The practical result is that researchers can use Claude Science alongside the other projects and tools they already have in Claude. Anthropic also said in that announcement that it would keep adding new capabilities built specifically for scientific research.